An automated pull request review needs to see the request's details and diffs, fetch data about the repository, read git blame and history, and post its review comments. All four of these jobs go through a single command-line tool, the GitHub CLI known as `gh`. That is how Anthropic's Code Review Plugin, the provider of the `/code-review` command, connects to GitHub.